# Worked Example: From Raw Capture to MP3 and MP4 with the Zoom Video SDK for Linux

A developer has built a headless bot with the Zoom Video SDK for Linux and wants to review the raw audio and video that it captures from a session. She uses the commands given in the Video SDK Linux guide of the partner-built Zoom plugin (anthropics/knowledge-work-plugins).

Before capturing, she creates one folder for each media type. The guide places these output directories relative to where the binary lives:

```bash
mkdir -p bin/output/audio bin/output/video
```

After the session, she starts with sound. Raw audio comes as PCM with 16-bit samples, a 32 kHz rate and a single channel, so she passes matching values to `ffplay`:

```bash
ffplay -f s16le -ar 32000 -ac 1 output/audio/mixed_audio.pcm
```

Next comes the picture. Raw video is in the YUV420P pixel format. The guide's command assumes 640x360, and it notes that the resolution should be adjusted as needed:

```bash
ffplay -f rawvideo -pixel_format yuv420p -video_size 640x360 output/video/video.yuv
```

Once both files play, she converts them with `ffmpeg`. The audio becomes an MP3:

```bash
ffmpeg -f s16le -ar 32000 -ac 1 -i audio.pcm output.mp3
```

The video becomes an MP4. This command adds two options that the playback command lacks, namely a frame rate of 30 and the `libx264` video codec:

```bash
ffmpeg -f rawvideo -pixel_format yuv420p -video_size 640x360 -framerate 30 -i video.yuv -c:v libx264 output.mp4
```

She ends with two separate files, `output.mp3` for the audio and `output.mp4` for the video.